When a law clinic student does not know where to begin researching, wants a roadmap for an issue, or has research already done and needs its gaps pointed out, the legal-clinic plugin in Anthropic's claude-for-legal repository has a command for the job. The student types it followed by the legal issue, which is the argument, for example:

```
/legal-clinic:research-start "habitability defense to nonpayment eviction in [State]"
```

That command runs the skill named `research-start`.